`ZOOM_WEBHOOK_SECRET` is a conditional `.env` key in the REST API environment variables reference of the Zoom plugin for Claude (`partner-built/zoom-plugin` in Anthropic's knowledge-work-plugins repository). The Required column reads "If receiving events", so the key is needed only by integrations that receive events from Zoom. It is used for signature validation of webhook events, and its value is located at Zoom Marketplace -> Event Subscriptions -> Secret Token.